Multiagent limits in Claude Managed Agents (beta) come in three parts. A multiagent session lets a coordinator agent delegate to the agents on its roster, the list in `subagents.predefined_agents`. That roster holds up to 20 entries, of which at most one can be `{"type": "self"}`, the entry that stands for the coordinator itself. Delegation goes one level deep, so a roster member must not have its own `multiagent` field. The session can hold at most 25 child threads, the context-isolated event streams in which subagents run, and idle threads are included in that count.